Hookify rules, which are `.local.md` files in the `.claude/` directory, take effect immediately on the next tool use. No restart is needed. The reason is that the hookify plugin's hooks are already loaded and read the rule files dynamically, so a rule that was just written is picked up the next time a tool is used.